**What the Admin API's API key endpoints can do**

The Admin API's key endpoints, wrapped in the Anthropic Python SDK (`anthropic>=1.1.0`) as `client.beta.organization.api_keys`, let an organization admin list, rename, deactivate, and archive the API keys in a Claude Console organization. Creating a key is not among their abilities. New keys come only from the Claude Console. That makes these endpoints a fit for a scheduled audit of existing keys and not a tool for provisioning new ones.